Where does the list of permitted tool-server addresses live, and what shape does it take? A developer prototyping a board-game rules assistant needs the answer, because the practice server listens on loopback and the proxy won't dial it.

For MCP tunnels on Claude Platform (research preview), the proxy's upstream allowlist is in `config/mcp-proxy.yaml`. It is a YAML list of CIDR address blocks, nested under `upstream:` and then `allowed_ips:`.

```yaml
upstream:
  allowed_ips:
    - 10.0.0.0/8
    - 172.16.0.0/12
    - 192.168.0.0/16
    - 127.0.0.0/8       # loopback, for local testing only
```

The first three entries are the RFC1918 private ranges that the proxy permits by default. They are repeated because setting `allowed_ips` replaces the default. The fourth, `127.0.0.0/8`, covers loopback and is for local testing only, so it comes out when the assistant moves past the prototype.